**"How Block orchestrates Claude Fable across thousands of pull requests"**

"How Block orchestrates Claude Fable across thousands of pull requests" is an interview that Anthropic published in its Perspectives category on October 8, 2026. The person interviewed is Bradley Axen, Head of AI Capabilities at Block. Axen spoke about three subjects: how frontier models like Claude Opus 5 and Claude Fable 5 have transformed what it means to be an engineer, how Block applies agent orchestration patterns with Fable, and what role safeguards play when every employee has access to frontier models.